### Are the "not_available" geo rows missing data?

*My Claude usage export has a chunk of tokens whose geo is `"not_available"`. I've been treating those as reporting errors and dropping them. Bad idea?*

Keep them, because they're real usage from older models. In reports from `/v1/organizations/usage_report/messages`, the usage endpoint of the legacy Usage and Cost API, the `inference_geo` data residency dimension is `"not_available"` for models released before February 2026, meaning those prior to Claude Opus 4.6 and Claude Sonnet 4.6. Those models don't support the `inference_geo` request parameter, so the report returns that value for them.

The value also works as a filter. To select only those models' usage and see which ones they are, add this to the query string:

```text
inference_geos[]=not_available&group_by[]=model
```